A security analyst notices that the agency's log dashboard has shown no new Claude activity since staff moved to Claude Desktop. The integration reports no error, so he assumes usage has dropped.

More likely the feed is still aimed at Claude for Government Web. Compliance API keys don't carry over from the web app, and a SIEM or log tool left on the old address misses new events and may show no error. The fix has two steps: an administrator creates a new Compliance API key in the Claude for Government admin portal, and the tool is pointed at the new address. He should also review the integration's queries and parsing, because event types and request parameters differ from those of the web app.